A team that wants to start each day with a groomed issue queue can have Claude Code label new issues, assign owners, and send a Slack summary every weeknight, using the issue tracker as a connector. A team whose documentation falls behind its APIs can have merged PRs scanned once a week, with outdated pages flagged and update PRs opened for an editor. Both jobs run on a cadence, so both use a schedule trigger on a cloud scheduled task, which is in research preview.